A chat product that shows users only Claude's final answer pays as much for reasoning as one that shows a reasoning summary. The Claude API charges all tokens that Claude uses to think at the output rate, visible or not, and adds nothing for producing the summary. The setting behind this visibility choice is `display`, part of the thinking feature, and changing it is not a cost control: whichever value a request uses, the billed amount stays the same.